**Checklist, please: what has to be in place before the Anthropic TypeScript SDK runs in a browser on my dev machine?**

Two things, a client option and a low-risk key.

First, browser support is off by default, so turn it on when you create the client:

```typescript
const client = new Anthropic({ dangerouslyAllowBrowser: true });
```

Second, create a Developer API key for the job. Scope it to one workspace, pick a workspace that holds no production data, and set a short expiration at creation time.

This setup is meant for developing or debugging on your own computer. Anything other people can open should call the Claude API from your back end. Some organization and workspace settings, such as zero data retention (ZDR), still reject browser requests with a 401 error.